`/v1/organizations/spend_limit_increase_requests` is the path for spend limit increase requests in the Claude API's beta Spend Limits API. A `GET` on the path itself lists the requests, with the most recent first. Adding a request's ID, `{spend_limit_increase_request_id}`, as a final segment and sending `GET` retrieves that single request.

```
GET /v1/organizations/spend_limit_increase_requests
GET /v1/organizations/spend_limit_increase_requests/{spend_limit_increase_request_id}
```